**I was going to paste `gs://google-acme-logs` as the bucket name for Anthropic External Storage in Terraform. That should be fine, shouldn't it?**

No, it breaks two rules. On the `anthropic_beta_external_storage` resource of the Anthropic Terraform provider, `provider_config.gcp.bucket_name` takes the name alone, so the `gs://` prefix has to go. The name also can't start with `goog` or contain `google` anywhere, which rules out `google-acme-logs` even without the prefix.

The remaining rules concern length and characters: the name has 3 to 63 characters, uses only lower-case letters, digits and hyphens, and both starts and ends with a letter or digit. A name such as `acme-safety-retention` satisfies all of them:

```terraform
gcp = {
  bucket_name = "acme-safety-retention"
}
```